**Q: Is it true that quote-build falls back to 15% for variance flags if the plant hasn't set a threshold? And does it drop plant values we marked as guesses?**

The first part is true, and guessed values are kept. The `quote-build` skill in Claude for Manufacturing reads its threshold from a line in the Plant context's machining data section:

```
Variance flag threshold: <percent>
```

When that line is absent, the skill uses 15% and prints "15% — default threshold, not plant-set" wherever a flag depends on it. As for guesses, a value tagged `Basis: assumed` in the `Machine classes` table or the `Cutting data` table is still used. It is the plant's number, recorded as a guess, so the skill labels it as assumed on every operation it touches.